**"drop_block" and the number `count_tokens` returns**

"drop_block" is a value of `thinking.block_binding.prefix_mismatch_behavior` on the Claude API, and it affects `/v1/messages/count_tokens` as well as message creation. On models with preserved thinking, such as Claude Opus 5.5 and Claude Mythos 5.2, a replayed thinking block fails the check when the conversation before it has changed. In this mode the counting endpoint answers such a request with status 200, and the token count it returns excludes the dropped block. The response carries no `input_transformations` to list what was removed.